**Three ways to give Claude an image**

Claude's vision capability lets the model analyze images, and there are three places to use it. In claude.ai, you upload an image the way you would upload a file, or you drag and drop it directly into the chat window. In the Playground of the Claude Console, you add images to any **User** message block. In application code, you include the image in an API request.

On the Claude API, an image is a content block, meaning one item in a message's `content` list, whose `type` is `image`. The block carries a `source` object that tells the API where the picture comes from, and that object has one of three types:

- `base64`: the image is encoded as base64 text and embedded in the request body.
- `url`: the block points to an image hosted online.
- `file`: the block holds a `file_id`, the identifier that the Files API returns after an upload.

The `file` type suits images that will be used repeatedly, and it also avoids encoding overhead. One upload produces an identifier that later messages can cite, so the base64 data does not have to be sent again.

Position in the prompt matters as well. Anthropic's guidance for vision is that results are best when images come before text, which parallels the advice to place long documents ahead of the query in text prompts. An image that follows the text, or that is interpolated with it, still performs well. When the use case leaves the order open, put the image block first and the question second.